# Code review: a report tool in the Python Claude Agent SDK

The submitted handler looks up a report in a dict named `REPORTS`, where each entry has `markdown` and `totals` keys.

```python
@tool("get_report", "Return a generated report", {"name": str})
async def get_report(args):
    report = REPORTS.get(args["name"])
    if report is None:
        return {"content": [{"type": "text", "text": "Nothing found"}]}
    return {
        "content": [{"type": "resource", "resource": {"uri": "file:///tmp/report.md"}}],
        "structuredContent": report["totals"],
    }
```

**Block choice: keep it.** A `resource` block embeds content identified by a URI and is intended for generated files and records from external systems. A report fits that description.

**Missing content: must fix.** The code assumes that the SDK will load `/tmp/report.md`. It won't, because `resource.uri` names the content and is not a path that gets read. The Markdown has to be supplied inline through `text`.

**Lost totals: must fix.** Python's `@tool` decorator forwards `content` and `is_error` and nothing else, so the `structuredContent` key is never passed through. JSON meant for Claude goes in a text block.

**Unknown name: must fix.** "Nothing found" is returned like a success. Setting `"is_error": True` (`isError: true` in TypeScript) with a descriptive message marks the call as failed and lets Claude explain the problem to the user.

```python
import json
from claude_agent_sdk import tool


@tool("get_report", "Return a generated report", {"name": str})
async def get_report(args):
    report = REPORTS.get(args["name"])
    if report is None:
        return {
            "content": [{"type": "text", "text": f"Unknown report: {args['name']}"}],
            "is_error": True,
        }
    return {
        "content": [
            {
                "type": "resource",
                "resource": {
                    "uri": "file:///tmp/report.md",
                    "mimeType": "text/markdown",
                    "text": report["markdown"],
                },
            },
            {"type": "text", "text": json.dumps(report["totals"])},
        ]
    }
```